Reviewing a teammate's work at a coffee roastery, a developer notices that the saved key for the order service came back with this field:

```json
"path_prefixes": []
```

She wonders whether an empty list means that nothing is reachable yet. It means the opposite. A Claude Tag Bundle credential, the stored secret that Claude uses to call an outside service from Slack, covers every path unless the create request sends path prefixes. One created without them is returned with an empty `path_prefixes` list. Claude can also use the credential with every HTTP method, so it isn't limited to reading.

If Claude should work only with the shipment-tracking part of the order service, the request needs to send path prefixes. This applies to the Claude Tag API, a beta for Claude Enterprise organizations only.